**Seeing and sizing the reasoning in a puzzle game**

A small studio uses Claude to check whether its generated logic puzzles have a single solution. Designers want to see how Claude reached a verdict and how much text that took. Their workaround asks for written steps in the reply, cuts them out with a regular expression, and estimates their size by character count.

Adaptive thinking, a form of Claude's thinking feature on Claude Platform, is the better fit. The developer works with thinking blocks, the parts of a response that carry Claude's reasoning. That reasoning can be read, and it can be streamed so that designers watch it arrive. The tokens it takes, the units in which text is measured, can be counted as well.

Anthropic's cookbook "Work with thinking blocks" covers reading, streaming and counting: https://platform.claude.com/cookbook/extended-thinking-extended-thinking.